**Having Claude build slides or spreadsheets during a spoken conversation**

A Pro, Max, Ultra, or Team subscriber can ask Claude aloud for a new presentation, an updated spreadsheet or a document, and continue the conversation as Claude works. This is possible from CarPlay, the web, Claude Desktop, and Claude Mobile. Free and Enterprise users have spoken conversations with Claude but lack this capability, and Claude for Apple Watch does not offer it either. It is known as giving Claude tasks in voice mode.